Amara's platform team likes uniformity, so their relay server converts every streamed reply into server-sent events and sets its own `Content-Type` header. Once Claude Code users on Amazon Bedrock are routed through it, their streamed replies can no longer be read.

These users connect with the Amazon Bedrock InvokeModel format, selected by `ANTHROPIC_BEDROCK_BASE_URL` with `CLAUDE_CODE_USE_BEDROCK=1`. In that format Claude Code reads the `/model/{model}/invoke-with-response-stream` response as the binary body that Bedrock returns:

```
Content-Type: application/vnd.amazon.eventstream
```

Claude Code can't parse the response once an LLM gateway converts it to server-sent events, and it also can't parse it if the gateway rewrites that `Content-Type` header. Amara exempts this route from both steps, so the gateway passes along Bedrock's binary body and its original header untouched.